**Subagents (Task tool) after a permission denial**

Subagents in Claude Code, run through the Task tool, were improved in version 2.1.0 on January 7, 2026. The change concerned permission denials, the cases where a requested action is refused. After the update, a subagent continued working once a permission was denied, which gave it room to try alternative approaches to its task.